A graduate student in tourism management needs a named executive's explanation of why a travel brand brought generative AI into its products. Chris Whyde, Senior Vice President of Engineering and Data Science at Lonely Planet, provided one in Anthropic's announcement of August 23, 2023. He said: "We've turned to Claude 2 on Amazon Bedrock to integrate generative AI in a scalable, reliable, and secure way, making it easier than ever for our customers to access our world-class travel content when and how they want." Claude 2 is an Anthropic model, and Amazon Bedrock is a fully managed service offering foundation models via an API. The student should attribute the claims about scale, reliability, security and customer access to Whyde.